Keeping the safety data bucket and the encryption key in its own hands is the arrangement Anthropic recommends to a company that serves Claude to customers. The exception is a customer who needs a bucket and key of their own. Two consequences ride on the decision: who feels the effect if the key or bucket fails, and whether portions of the company's prompts could become visible to a customer. The company makes this decision when it picks a path for offering Enterprise Frontier Safeguards (EFS), which is in beta for customer traffic.